An office manager at a design studio, who isn't a lawyer, saw an email suggesting a trademark renewal had gone through, and she wants to tick it off. Recording it means running `/ip-legal:portfolio --update`, Mode 4 of the portfolio skill in the ip-legal plugin of Anthropic's claude-for-legal repository. That mode has a consequential-action gate, a check made before a maintenance filing or fee payment is recorded.

The skill has Claude read `## Who's using this` in `~/.claude/plugins/config/claude-for-legal/ip-legal/CLAUDE.md`. If the Role is Non-lawyer, Claude asks whether she has confirmed the filing with the attorney or foreign associate who actually made it, or with USPTO TSDR, WIPO Madrid Monitor or the relevant registry. If yes, the update proceeds; if no, it is not recorded as filed yet. The check exists because a wrong record doesn't move the real deadline.